**Q: Can a Claude Code mod see my prompts, or does it only draw UI?**

It sees them, and it can do more than watch. A mod is a plugin whose event handlers run inside Claude Code. After it loads, it sees every prompt you send and every tool call Claude makes. It can also change the session: rewrite a prompt or a tool call, submit a prompt as if you had typed it yourself, or send a message to another of your sessions. Two more abilities matter before you install one. A mod can approve a tool call before you're asked, and it can spend your usage by calling a model on your plan or API key. Stick to authors and marketplaces you trust.